`.env` and `access.json`, the two state files of the Discord channel plugin for Claude Code, are read on different schedules. The server reads `.env` once at boot, so a changed bot token takes effect only after a session restart or this command:

```
/reload-plugins
```

The `/discord:configure` skill tells Claude to mention this after saving a token. The server re-reads `access.json` on every inbound message, so policy changes made through `/discord:access` apply immediately, with no restart.